A freelance web developer notices a colored banner sitting just above the box where Claude Code asks whether it may edit a file. He wonders whether an add-on has redrawn the approval question itself.

It hasn't. The permission prompt always appears as Claude Code draws it. What he sees comes from a mod, a plugin that runs code inside Claude Code. In the terminal, on Claude Code v2.1.333 or later, a mod can draw above the permission prompt using the `Ask` render site, a place in the interface where mods can draw. The banner is the mod's content, and the prompt below it is Claude Code's own.

When deciding whether to approve, he reads the prompt itself. To check whether his own mod is the source of the banner, he can start a session with `claude --safe-mode`, which turns users' mods off.